`allowManagedHooksOnly`, `allowedHttpHookUrls`, `allowManagedMcpServersOnly`, `allowedMcpServers`, `deniedMcpServers`, `allowManagedPermissionRulesOnly`, `strictKnownMarketplaces`, `strictPluginOnlyCustomization` and `disableSideloadFlags` form one group of keys in Claude Code's HIPAA settings example, `settings-hipaa.json` in anthropics/claude-code. Together they make hooks, MCP servers, permission rules, plugins, skills and agents come from managed settings. The lock is partial. Bundled skills, built-in agents, and hooks from plugins that managed settings force-enable still load, and CLAUDE.md files and output styles aren't locked.